**Explicit cache breakpoint: two reasons to add one**

An explicit cache breakpoint is a marker the developer places on the static prefix of a Claude API prompt, meaning the part that stays identical across calls. It is the step taken after automatic prompt caching, and two situations call for it:

- Many independent conversations share the same prefix.
- The layers of the prefix change at different rates.

Nothing dynamic may sit above the breakpoint. Content that varies belongs in the user turn.